**Q: Claude Cowork on a phone or in a browser. Which plans?**

On web and mobile, Claude Cowork is available on Pro, Max, Ultra, and Team plans, and it's in beta on Team. Enterprise users get Cowork on web and mobile only when an owner of the organization enables it, so if you're on Enterprise and can't find it in the browser or on your phone, ask an owner whether it has been turned on. Desktop is simpler: Cowork is available there on all five paid plans, meaning Pro, Max, Ultra, Team, and Enterprise.